**Claude Approvals on branches other than the default branch**

An enforced Claude Approvals policy reaches beyond the default branch: it also covers GitHub pull requests into other branches. Before enforcing, list each branch whose merges the **Claude Approvals** check should gate, since the check is then made required on each one. One case needs care. On those other branches, a pull request that has no file covered by the policy gets no check at all, so a required check waits.